Synapse.org is a plugin listed in the Claude marketplace at claude.com/marketplace/plugins/synapse-org. Its one-line description reads "Search and metadata tools for Synapse scientific data". Synapse holds scientific datasets from collaborative research projects, and the plugin's tools search that data and retrieve metadata about it. The listing page carries an "Add to Claude" link for adding the plugin.